Checking how long to keep an old Enterprise Frontier Safeguards (EFS, in beta) key or bucket on Google Cloud's Agent Platform means reading field names that vary by SDK language. In C# or Go, code that retrieves a project's settings from the Claude API's beta data controls API reads `ExpiresAt`, with items listed under `RetiredKeys` or `RetiredBuckets`. Java and PHP code reads `expiresAt`, `retiredKeys` and `retiredBuckets`. These correspond to the API's `expires_at`, `retired_keys` and `retired_buckets`.